**How an unsendable API key or saved login is reported**

When the credential saved by `/login` contains a character that an HTTP header can't carry, Claude Code says `Not logged in`, and running `/login` stores a new one. The same defect in `ANTHROPIC_API_KEY` yields a different message with a description attached, such as:

```text
Invalid X-Api-Key header value from ANTHROPIC_API_KEY: it contains a line break at character 41 (120 characters on 2 lines).
```

That description follows `Invalid API key · Fix external API key`, and the API never saw the key.